**Before and after: cleaning up pasted URLs**

A developer copied addresses from a browser into the web tool entries of a Claude Managed Agents agent (beta header `managed-agents-2026-04-01`). These Python SDK entries belong in the `configs` list of `agent_toolset_20260401`.

Before:

```python
[
    {"name": "web_search",
     "allowed_domains": ["https://arxiv.org", "example.com/blog?page=2"]},
    {"name": "web_fetch",
     "allowed_domains": ["*.arxiv.org", "example.com/*", "bücher.example.org"]},
]
```

After:

```python
[
    {"name": "web_search",
     "allowed_domains": ["arxiv.org", "example.com/blog"]},
    {"name": "web_fetch",
     "allowed_domains": ["arxiv.org", "example.com", "xn--bcher-kva.example.org"]},
]
```

The scheme in `https://arxiv.org` and the wildcard in `*.arxiv.org` had to go, because a domain is written as a plain hostname. A port, as in `example.com:443`, would fail for the same reason. One trailing `/` is harmless, as the API ignores it.

Paths split the two tools. A `web_fetch` domain can never have one, so `example.com/*` became `example.com`. A `web_search` domain may keep a suffix like `/blog`, but the path cannot hold spaces, `?`, `#` or any of `$ , | ^ !`, which is why the query string was cut. The bare `example.com` would be the better choice for search too, since the search provider matches path suffixes as URL patterns and not as strict host rules.

The `ü` was outside the permitted characters, which are ASCII letters, digits, hyphens, underscores and dots. An internationalized name goes in its `xn--` (Punycode) form. Credentials, whitespace, and a label that begins or ends with a hyphen are rejected as well.

To find the offending string, read the start of the 400 `invalid_request_error` message, which gives the list and a zero-based position. In `allowed_domains.0: IP addresses are not supported; provide a plain hostname like "example.com"`, the culprit is the first allowlist entry.